A developer can sign in successfully at the identity provider and still fail Claude Code's in-app Workforce Identity sign-in, because Google Cloud won't trade the ID token for a Google Cloud token. The admin then compares the Enterprise Admin Console **Connection** page with the workforce pool and its provider in Google Cloud: **Workforce Identity audience**, **Workforce Identity billing project**, and whether **Client ID** under **Workforce Identity IdP (OIDC)** matches the provider's client ID. Claude Code reports this case as `Google Cloud refused this sign-in. Ask your admin to check the Workforce Identity settings.`